# Two ways to be wrong: under-flagging and over-flagging an invention

A first-pass screen of an invention disclosure can err in two directions. The `invention-intake` skill in the ip-legal plugin of Anthropic's claude-for-legal repository weighs these errors unequally, using the image of a door that does or does not allow a return.

| | Under-flagging | Over-flagging |
|---|---|---|
| The error | An invention that should have been filed is passed over. | An invention is sent on for further work that finds nothing. |
| The cost, per the skill | The one-year US bar runs, foreign rights are lost at first public disclosure, and the competitor files first. | A prior-art search comes back empty. |
| The door | One-way | Two-way |

The instruction that follows from this comparison is short: "Stay on the two-way door side."

The screen is limited in what it can see. The skill labels its work "a first-pass screen by a non-specialist, not a patentability opinion," and requires that statement, undiluted, at the head of each output. It runs no prior-art search, makes no assessment of what is in the art, and constructs no claims.

What it does look for are the clear cases at either end. On the negative side sit the obvious disqualifiers, such as a product already on the market, a public disclosure two years ago, or a plainly abstract idea. On the positive side sit the obvious go-aheads, such as a new mechanism, a technical advance, recent conception, or secret use. An invention that falls between those two groups needs a prior-art search and a registered practitioner's review.